**What does a single user profile look like when it comes back from the Claude API's list endpoint?**

In the example response for `GET /v1/user_profiles`, each entry in `data` has an `id` that begins with `uprof_`, such as `uprof_011CZkZCu8hGbp5mYRQgUmz9`, and a `type` of `"user_profile"`. The other fields shown are:

- `access_type`, with the value `"application"` in the example
- `created_at` and `updated_at`, timestamps like `"2026-03-15T10:00:00Z"`
- `name`, shown as `"Example User"`
- `metadata`, an empty object in the example
- `enforcement_actions`, an empty array in the example
- `enforcement_status`, shown as `"unrestricted"`
- `external_user_details` and `programs`, two nested objects